**Q: How do I tell the Claude Console which of our workload tokens count as our Sign in with Claude app? Can I match loosely to save maintenance?**

Go to the app's **Client authentication** tab and select an **Identity provider**, the issuer that signs your back end's tokens. If yours isn't there yet, use **Register a new issuer**. Next, define which tokens match, either with a **Subject pattern** checked against the `sub` claim or with claim conditions under **Advanced match options**.

Avoid loose matching. `auth.claude.com` accepts any token from that provider that satisfies your settings, so a broad pattern can admit tokens beyond your back end's own. Make the match as narrow as your back end allows. This signed-JWT setup applies to confidential clients in the beta for signing in with Claude.